**Two good moments to pass along what the user said**

Claude ending its turn is one, and a response whose only call is `wait` is the other. When a user's message can be delayed during async work on the Claude API, save it for either moment. Sending it while Claude is in the middle of other tool calls often means that Claude's reply doesn't come back to you. What's missing at that point is a wait answer, the `tool_result` where Anthropic's recommended text about replying to the user is placed.